Claude for Financial Services Skills activate automatically when a request is relevant, but a user can also instruct Claude explicitly to use one. Whenever a deliverable has to fit an existing workflow, the recommended habit is to name the desired skill and the required output format in the same prompt. A comps request can ask for five public peers, multiples, operating metrics and a short rationale, then end with "Please use the comps analysis skill." The habit carries beyond these six Skills, which are in research preview for Claude for Financial Services users admitted through a waitlist.